**From free-text survey comments to a one-page brief**

An HR team that has closed an engagement survey often holds a file of written comments and needs something short to give leaders. Claude Cowork can condense those comments into a single page, called a People brief, with the leading themes, quotes that back them up, and an action plan covering 30 days. Claude Academy teaches this as a 10-minute HR use case under the title "Engagement survey to action plan."